Creating an agent and reviewing one are separate jobs in Claude Managed Agents (beta), and the `claude-api` skill has a command for each. If you have no agent yet and want Claude Code to set one up, type `/claude-api managed-agents-onboard`. If the agent already exists and you want its settings measured against "Secure your Managed Agents deployment" while leaving them as they are, type `/claude-api managed-agents-secure`. The review command belongs to the skill version that ships with Claude Code.